After a developer stops Claude Sonnet 5.5 from reasoning up front on the Messages API, responses may get worse in ways that involve tools. Claude may not make a call that the job depends on, or the call may show up written out as plain text. Both are quality risks of turning off thinking on the models that permit it. Fixes for them, and for errors that concern `"disabled"` or `"between_tools"`, are collected in Claude Platform's Turn off thinking troubleshooting page.